**Claude Opus 5.6 runs a few words past my hard cap. Fix?**

Claude Opus 5.6 can slightly overshoot a word or character limit. If your cap is strict, and only then, add system prompt text that sets a lower target. Anthropic's sample begins:

```text
When you're given a maximum word or character count, by the user or in these instructions, aim for about 70% of it, because your replies come out longer than you estimate. When you edit the user's own text or write a piece for a form or application, stay just under the limit instead.
```

The second sentence exempts edits of the user's text and pieces for forms or applications from the 70% target. With the full sample, which also covers a limit's duration and safety information, nearly all replies in Anthropic's testing fit, and most landed about 20 percent under.